**`values.yaml`, `values.schema.json` and `examples/` in the `cma-sandboxes` chart**

The Helm chart `cma-sandboxes`, which installs self-hosted Claude Managed Agents sandboxes on Kubernetes, includes three aids for configuration. `values.yaml` documents every setting that the chart accepts. `values.schema.json` refuses a setting whose name is misspelled. The `examples/` directory holds a complete settings file for each kind of cluster.